**Q: Every Verify connection check was green on our Claude Enterprise MCP tunnel, then it dropped when the firewall team closed direct egress. How can both be true?**

Those checks confirm a connection to Anthropic, but they don't confirm which route it takes. A tunnel client that was never given the HTTP forward proxy's address goes straight to Anthropic and passes them anyway. It stays connected only while the direct route exists, so it disconnects once your network team or the egress policy closes that route.

The test that tells the two routes apart is the tunnel client's `doctor` command, which shows how the client connects. Look for a `path` line naming the forward proxy and an `auth` line starting with `OK` for each of the two `relay.anthropic.com` hostnames. Leave the direct route open until you see that.